**Q: I honestly don't know which HubSpot plan we pay for. How would the social-content-engine skill in Anthropic's Small Business plugin work out whether it can schedule posts there?**

When it is unclear whether you have HubSpot Marketing Hub Professional, the social-content-engine skill tells Claude to run a tier check:

```
GET /crm/v3/objects/companies?limit=1
```

Claude then looks at the `subscriptionType` on the account. If HubSpot's social endpoints return a 403, the skill has Claude explain the limit and offer an alternative, in these words: "HubSpot campaign staging requires Marketing Hub Professional. Your current plan doesn't include it. I can export a scheduling CSV instead — would that work?" That CSV can be imported into Buffer, Later or another scheduler.